An investment team that wants comprehensive due diligence automated, tailored investment insights generated, or key performance indicators (KPIs) extracted and analyzed across a whole portfolio can get each of these from the Claude-powered platform of BlueFlame AI. Anthropic's customer case study names two further functions for BlueFlame's customers: deal room documents are processed automatically, and hundreds of companies can be compared simultaneously.